**We call the Claude API over plain HTTP with no SDK. What are the routes for Managed Agents memory stores?**

They sit under the base path `/v1/memory_stores`. Memory stores are the Claude Managed Agents feature (public beta) for keeping small text files across sessions, and the routes include:

```
POST   /v1/memory_stores
POST   /v1/memory_stores/{memory_store_id}/archive
GET    /v1/memory_stores/{memory_store_id}/memories
POST   /v1/memory_stores/{memory_store_id}/memories/{memory_id}
GET    /v1/memory_stores/{memory_store_id}/memory_versions
```

This list is a selection, not the complete set. Memories and their version history are both nested beneath a store ID. These requests use the `agent-memory-2026-07-22` beta header. Leave `managed-agents-2026-04-01` off, because a memory store request carrying both headers returns a 400.